# Troubleshooting a multi-turn PTC agent in Python

These entries cover an agent that uses programmatic tool calling (PTC), where Claude writes code that calls your tools from the code execution environment. They are based on the Claude Cookbook loop of November 24, 2025, which uses the Anthropic Python SDK's beta messages API with `"advanced-tool-use-2025-11-20"`.

**Later requests are not tied to the container.** The container is where Claude's code runs. A stateful workflow has to save its ID, which starts with `container_`, and pass it on the next request. Single-turn workflows do not need this.

```python
response = client.beta.messages.create(
    **request_params,
    betas=["advanced-tool-use-2025-11-20"],
    extra_body={"container": container_id} if container_id else None,
)
if hasattr(response, "container") and response.container:
    container_id = response.container.id
```

**The container has expired.** Its expiry time is in `response.container.expires_at`. Once that has passed, restart the workflow.

**A response holds several tool calls and the replies are in doubt.** Compare your ordering with the tutorial's. The assistant's `response.content` goes into `messages` first. Then the `tool_result` blocks for every call in that response, collected in a list, go back together in one user message:

```python
messages.append({"role": "assistant", "content": response.content})
# run each tool and fill tool_results
messages.append({"role": "user", "content": tool_results})
```

**The stop reason is neither `"end_turn"` nor `"tool_use"`.** The tutorial's loop counts this as unexpected and does not go around again. It prints the reason and returns whatever text is available, with a fallback message:

```python
print(f"\nUnexpected stop reason: {response.stop_reason}")
final_response = next(
    (block.text for block in response.content if isinstance(block, BetaTextBlock)),
    f"Stopped with reason: {response.stop_reason}",
)
```